`ENV["ANTHROPIC_API_KEY"]` is the default source of the API key for a client in the Anthropic Ruby SDK. These two lines therefore build equivalent Claude API clients:

```ruby
anthropic = Anthropic::Client.new(api_key: ENV["ANTHROPIC_API_KEY"])
anthropic = Anthropic::Client.new
```

One kind of key needs something extra. When the variable holds a personal key or a service account key that is scoped to the organization, requests have to carry the workspace ID in the `anthropic-workspace-id` request header.